Sign-in rules and provisioning rules, the two kinds of routing rule that place people in Claude for Government organizations, are each kept as an ordered list. Evaluation starts at the top and moves down, and the first rule that matches wins. Duplicates aren't allowed: any given condition can have only one sign-in rule, and any given directory group can have only one provisioning rule.